**Q: Our platform's global ids have slashes and colons in them. I'm assuming I can hand those to a `/scaffold-commerce-agent` agent as they are, without a translation layer?**

A: Yes. In code generated by `/scaffold-commerce-agent`, from the commerce-builder plugin in anthropics/commerce-agents, ids are opaque strings that get passed through unchanged. A platform's global ids, which may contain `/` or `:`, therefore serve directly as product, listing, variant, and change ids.

The same rule set covers writes that your platform deduplicates. Such a write takes an idempotency key, the value the platform uses to recognize a repeated request, and the generated code derives that key from the session id and a hash of the cart lines.